Two easy mistakes produce 400 errors on a Claude API message thread (beta). One is including `system` or `tools` on a continue request. The other is letting a fixed field like `tool_choice` or `thinking` drift from the value on the create request. Developers who would rather not assemble each request themselves can have it done for them: the create-only fields are left out after the first turn and the fixed fields are repeated on each one. That is the job of the SDK thread helper, created in Python with `client.beta.messages.thread`.